**Where should clipping of long command output happen, my side or Anthropic's?**

Your side. The Claude API leaves tool results as you send them, and a request that is too big gets rejected instead of trimmed. When a command requested through the Claude bash tool dumps a large file or prints verbosely, shorten the text before you put it in the `tool_result` block. A Python helper that keeps the first 100 lines:

```python
def truncate_output(output, max_lines=100):
    lines = output.split("\n")
    if len(lines) > max_lines:
        truncated = "\n".join(lines[:max_lines])
        return f"{truncated}\n\n... Output truncated ({len(lines)} total lines) ..."
    return output
```

The appended note tells Claude that the text was cut and how many lines the full output had.